**Q: On our shared Mac, the self-hosted Claude Managed Agents worker runs under a separate account, not mine. How do I create the directory for memory stores, and who should own it?**

The worker's user must own it. With administrator rights, run this command:

```bash
sudo mkdir -p /System/Volumes/Data/mnt/memory && sudo chown "$USER" /System/Volumes/Data/mnt/memory
```

`$USER` is your own username, so in your case replace `"$USER"` with the name of the worker's account.

The location is only one option. If you choose another, change the path in the `/etc/synthetic.conf` line that defines the `/mnt` link so that the two match. Anthropic has tested only `/System/Volumes/Data/mnt`. Memory stores in self-hosted sandboxes are in beta.